Telling where an Agent Skill came from takes one extra step of lookup after migrating off the Claude Skills API beta. Under the `skills-2025-10-02` header the origin is a bare string with two values, `"custom"` and `"anthropic"`. Without the header it is an object such as `{"type": "custom"}`, and `"anthropic_example"` is the value for the example catalog. A direct string comparison has to move to the nested `type`. The field that changes shape is `source`.